Support for deferred execution on a Model Context Protocol (MCP) server need not be fixed: it can cover only certain request types, or change with load and resource availability at runtime. Capabilities express that kind of variation poorly, and declaring support request type by request type would add significant protocol complexity for little gain. This reasoning led SEP-1686 (Tasks), created 2025-10-20, to prefer implicit detection over capability declarations, calling it simpler and more flexible. Changes to MCP made after that proposal was finalized are not reflected in it.